# Checklist: Irregular Names in the Zoom Video SDK for Linux

Several identifiers in the C++ Zoom Video SDK for Linux differ from what a developer would guess. They appear below exactly as the Linux API reference in the partner-built Zoom plugin spells them.

- **`autoLoadMutliStream`** is the bool in `ZoomVideoSDKSessionContext` that auto-loads multiple streams; note "Mutli". It sits beside `sessionIdleTimeoutMins`, the idle timeout in minutes, whose default is 40 and where 0 means never time out.
- **`GetAudioDeviceTestHelper()`** starts with a capital G. The other settings getters on the main interface `IZoomVideoSDK` are lowercase: `getAudioSettingHelper()`, `getVideoSettingHelper()`, `getShareSettingHelper()` and `getNetworkConnectionHelper()`. Its return type also orders the words differently: `IZoomVideoSDKTestAudioDeviceHelper*`.
- **`ZoomVideoSDKSteamingJoinContext`** is the streaming join context struct, written "Steaming" without the r.
- **`Jitter`** is capitalised in both session statistics structs. In `ZoomVideoSDKSessionAudioStatisticInfo` it accompanies `frequency`, `latency`, `packetLossAvg` and `packetLossMax`.
- **`frame_width` and `frame_height`** use underscores in `ZoomVideoSDKSessionASVStatisticInfo`, whose remaining fields are `fps`, `latency`, `Jitter`, `packetLossAvg` and `packetLossMax`. By contrast, `ZoomVideoSDKVideoStatisticInfo` and `ZoomVideoSDKShareStatisticInfo` use plain `width` and `height`, together with `fps` and `bps`.
- **`frame`** is the FPS field of `VideoSourceCapability`, which has no field called `fps`:

```cpp
struct VideoSourceCapability {
    unsigned int width;
    unsigned int height;
    unsigned int frame;  // FPS
};
```

- **Struct prefixes vary.** `VideoSourceCapability`, `FileTransferProgress` and `InvitePhoneUserInfo` carry no `ZoomVideoSDK` prefix, while `ZoomVideoSDKVideoStatus` (`isOn`, `hasSource`) and `ZoomVideoSDKAudioStatus` (`isMuted`, `isAudioConnected`, `audioType`) do.